**Why later thinking can become invalid after trimming history yourself**

An application rewrites earlier turns of a Claude API conversation in its own code, dropping old results once a subtask ends. On a model that runs the preserved-thinking check, that edit invalidates the thinking produced after those turns. On top of this, cached prompt content stops matching from the edit forward. The technique is a client-side prune at natural boundaries, and it must be gated wherever the preserved-thinking check applies. Server-side context editing and compaction are the other options for the same buildup.